**Q: If an incoming message is waiting for my approval in Claude Code, mods can't see it until I approve, right?**

They can. A message that's held for your approval reaches a mod's `session.receive` hook first, so the mod can read text that you haven't approved yet. That hook handles messages arriving for a session before Claude reads them. A message that the session's inbound controls refuse on arrival is treated differently: `session.receive` doesn't fire for it at all.

If you're writing such a hook, note that its `next(e)` call, which passes the message along, rejects when the message isn't delivered, so be ready for that rejection.